Before a backend handles Zoom webhook events at runtime, three things are arranged in the Zoom Marketplace portal: the events to subscribe to (`meeting.started` and `meeting.ended`, among others), the URL of the webhook endpoint, and the webhook secret token, which you obtain there. The Zoom plugin for Claude groups them as configuring Event Subscriptions, the one-time setup phase of its REST API + Webhooks pattern.